Daloopa, S&P Global and Box each have a separate job in the example prompt of Claude Academy's financial modeling use case. Claude is asked to get the target company's historical revenue, EBITDA margins, customer metrics and growth rates from Daloopa. From S&P Global it pulls comparables, meaning public companies in the same sector, with their current trading multiples, growth rates and margin profiles. Box holds the firm's investment committee (IC) template, which Claude uses as the structure of the model. All three are reached through connectors enabled in Claude.